**One turn, in order: a request through `merchant_agent_sdk`**

This sequence follows a message through the Claude Agent SDK runtime of the merchant agent in Anthropic's anthropics/commerce-agents repository.

**Before the turn.** The host calls `options, toolset = make_options(backend=MyMerchantBackend())`, a function in `agent.py`; without a backend argument, the mock `MockRetailMerchant` is used. Skills are made available by `ensure_project_skills`, which links `../skills/*` into the gitignored `.claude/skills/` directory. The host opens `ClaudeSDKClient(options=options)`, imported from `claude_agent_sdk`.

**Sending.** The host awaits `run_turn(client, message, toolset=toolset)`. For the models the README calls earlier models, `run_turn` grounds the request itself, running the reads the grounding rules call for and appending their results to the message.

**In the loop.** The Claude Code CLI started by the SDK drives the agent. The static prompt from `merchant_agent.prompt` includes the skill index and `SKILL_TOOL_ADAPTER` from `commerce_common/agent_sdk.py`, which sends the model to the `Skill` tool rather than `load_skill`; the options allow `Skill` for the linked names. Store operations travel as `mcp__merchant__*` calls to `merchant_tools.py`, an in-process MCP server over `MerchantToolExecutor`.

**Closing.** On an earlier model, a post-tool-batch hook ends the turn on its chips, while on an older CLI the model writes a closing line. When an earlier model finishes a change request with nothing staged, `run_turn` sends the staging reminder as a second pass.

**After the turn.** The host receives a result with three fields: `result.text` is the reply, `result.ui` is a list of `{"component": ..., "payload": ...}` items to render, and `result.tool_calls` gives the tool names in call order.